Under the `brief-section-drafter` skill in the litigation-legal plugin of Anthropic's claude-for-legal repository, a pinpoint cite (a citation to a specific page) must support the whole proposition. If a brief says "opposing counsel said X, Y, and Z" and gives one pinpoint, Claude is to verify that it supports all three. When it supports only Z, there are two fixes. One is splitting the cite, as in "said X (Tr. p. 10), Y (Tr. p. 12), and Z (Tr. p. 15)". The other is narrowing the proposition to what the pinpoint actually supports.